Logging a completed call in Salesforce, like every other Salesforce step of Anthropic's `crm-autopilot` skill (small-business plugin), takes three beats. Claude is told to state the need in plain words, for example "log a completed call", and pick from the ranked operations that come back. It then reads that operation's parameters and any ordered steps before calling, a beat the skill forbids skipping since the parameter names are the operation's own and not those of its reference file. Only then is the call made. The beats map to `discover`, `describe`, and either `dispatch_readonly` or `dispatch`, the four tools of the Headless 360 server.